**Why each project may get its own Claude Code config folder**

A separate config folder appearing for every project can come from a tilde that Claude Code never expanded. If the configured folder's value starts with `~`, the character is left unexpanded, and one config folder per project is the outcome. Since version 2.1.352, Claude Code shows a startup warning about this case. The variable to check is `CLAUDE_CONFIG_DIR`.